The internal-comms skill's company newsletter guide, found in Anthropic's anthropics/skills repository, includes the calendar among the tools Claude should try if it has access. Claude is to check for meetings with large attendee lists, particularly All-Hands meetings and big company announcements. The guide adds that any documents attached to those meetings are great links to include in the newsletter.